Salespeople who "don't want to spend all day thinking about outbound" need AI-written messages of good enough quality, and the first AI implementations at one sales platform did not reach that level. Tyler Phillips, the company's AI Product Lead, described the technology as something that "can be very powerful, but it's not very accessible." Anthropic's customer story attributes these disappointing early experiments, which used AI models other than Claude, to Apollo.